`allowed_tools` is an option of `ClaudeAgentOptions` in the Python Claude Agent SDK. It lists the tools that Claude may use freely, without asking for approval, which is critical for autonomous operation:

```python
ClaudeAgentOptions(allowed_tools=["WebSearch"])
```

A tool missing from the list is still available, but it requires approval before use. Read-only tools such as `Read` are the exception, as they are always allowed by default.